`RIVET_PORT` is one of the port keys in the Rivet SDK environment variable reference of the partner-built Zoom plugin for Claude. It sets the HTTP receiver port for a Rivet-based integration that uses a single module. The key is optional, and the reference describes its default as "often 8080", which stops short of promising that number in every case. Multi-module setups have their own per-module port keys, such as `RIVET_CHATBOT_PORT`.